# Support desk answers: session webhooks in Claude Managed Agents

The replies below answer developer questions about session webhooks, a beta feature of Claude Managed Agents.

**"Our session paused at its budget. We raised the budget, and later the same webhook came again. Is that a duplicate?"**
Not necessarily. `session.budget_reached` fires at most once per budget value, and changing the budget arms it again. A session that reaches a budget of "500" and then a new budget of "1500" can send it twice. Amounts are in cents, so those values are $5 and $15.

**"We renamed a session. Which event covers that?"**
`session.updated`, which reports changes to session properties such as the name or configuration.

**"Does `session.outcome_evaluation_ended` mean all evaluation is over?"**
It reports that outcome evaluation completed for a single iteration. Read it as one iteration's marker.

**"We rely on `session.status_idled` to know when to respond, yet a tool call went unanswered."**
That webhook, named `session.status_idle` on the event stream, signals that the agent awaits input such as a tool permission approval or a new user message. Async tools break the assumption: such a call can wait while the session is still `running`, and the webhook might not fire. Answer async tool calls from the event stream as they arrive.

**"We got `session.thread_created`, but the agent called no subagent."**
Two other causes exist. Consulting the session's advisor opens a thread, and so does each thread of a workflow run. Workflow run threads also emit `session.thread_idled` and `session.thread_terminated`, and they terminate when the server archives them, by the end of the run.